The `user.id` attribute on Claude API spans needs OpenTelemetry setup that varies by Anthropic SDK language. Every SDK except C# requires the W3C baggage propagator to be registered, so that the `user.id` baggage entry (a key-value pair in the `baggage` header) reaches the API. TypeScript needs a registered context manager as well. Two conditions keep the attribute off even with correct setup: the API drops an ID that contains an email address, and it doesn't set `user.id` when your organization has a HIPAA or FERPA data-handling restriction with Anthropic.